**Writing channel guidance without repeating company-wide rules**

A rule such as "Link to the ticket number" that is already stored for the workspace doesn't need to be pasted into each Slack channel. Claude Tag combines the text from every level, starting with the broadest and separating levels with a blank line, and Claude reads the result in every session. The channel needs only its additions. This joining applies to the `instructions` setting of the Claude Tag API, in beta for Claude Enterprise organizations only.